Sellers who want information on US state and local government buyers while working in Claude have a marketplace listing aimed at that need. It covers open requests for proposals (RFPs), signals from public meetings that come before an RFP, contacts at agencies, and what agencies spend with vendors. The listing, which describes this as sales intelligence, is Civic IQ, and its address is claude.com/marketplace/plugins/civic-iq.